Before pulling usage reports from Zoom, a developer needs an account with admin or owner status and the `report:read` scope. Those requirements come from the usage-reporting guide in the partner-built Zoom plugin for Claude. The sample calls in that guide, titled "Usage Reporting & Analytics", carry the access token as a bearer credential. Its curl commands write the header as `Authorization: Bearer {accessToken}`, and its JavaScript passes the same header in the axios options:

```javascript
headers: { 'Authorization': `Bearer ${accessToken}` }
```